No event loop is needed when a Rust program streams only because its reply is long. Picture a script that asks for a lengthy translation with `.max_tokens(64_000)` and uses the result once it is complete. The Anthropic Rust SDK (beta) requires streaming for large `max_tokens` values, but it can assemble the message itself. The method that turns this on is `accumulate()`, chained between `create_stream(params)` and `.await`; the next line can already await `final_message()`.

```rust
let stream = client.messages().create_stream(params).accumulate().await?;
let message = stream.final_message().await?;
println!("{}", message.text());
```